Testing a single pod isn't enough to show that a Helm-deployed MCP tunnel in Claude Enterprise uses the network's HTTP forward proxy. Each pod returned by `kubectl -n mcp-tunnel get pods -l app.kubernetes.io/component=gateway` needs a run of its own, and only after the rollout is over and old pods have left that list. Substitute your install name if it isn't `mcp-tunnel`, fill in `<pod>`, and call the tunnel client's `doctor` command:

```bash
kubectl -n mcp-tunnel exec <pod> -c tunnel-client -- \
  /tunnel-client doctor --config /etc/tunnel-client/config/tunnel-client-config.yaml
```